A ranked accuracy figure for each prompt configuration comes from counting how many cells say "PASS" in each column, dividing by the number of rows and multiplying by 100. In Python with pandas, skipping the first two columns (label and text):

```python
import pandas as pd

df = pd.read_csv("./data/results.csv")
scores = df.iloc[:, 2:].astype(str).apply(lambda x: x.str.count("PASS")).sum() / len(df) * 100
print(scores.sort_values(ascending=False))
```

The CSV holds results from Promptfoo, the open-source evaluation toolkit used in the Claude Cookbook's "Classification with Claude" guide. Running that evaluation yourself starts with `cd ./evaluation` and the setup steps in `./evaluation/README.md`.